Turning off every URL source for the `web_fetch` tool at once is not accepted by the Claude Managed Agents beta API. The value "none" makes one source contribute no fetchable URLs, but a configuration that puts "none" on all three source keys gets rejected. At least one key must hold some other value. The restriction applies to the `BetaManagedAgentsWebFetchURLSourcesParams` object.